**Three checks for a rejected Zoom request body**

A value sent as a string where a number belongs, or the reverse, is one thing to rule out when Zoom's REST API refuses a request's fields. Two more are a required field that was left out and a field whose format differs from what the API documentation specifies. The common-errors reference of the Zoom plugin in Anthropic's knowledge-work-plugins repository gives these three checks as its solution for field validation errors.